**Append, don't rewrite, when thinking blocks are in the history**

An application using a Claude API model with preserved thinking wants to correct an early user message. The safe approach is to add the correction as new content and leave the old message intact. Rewriting a message that precedes a thinking block, or modifying the tools or system prompt, and then returning that block makes the request fail. If that has already happened, discard the invalid thinking blocks to carry on. The error text includes `The block is bound to a different conversation`.